Customer-managed encryption keys (CMEK) affect which features an organization can use with Claude Fable 5.2 and Claude Mythos 5.2. In a CMEK organization, structured outputs aren't available for either model, as is also true for Claude Fable 5.1. The limit covers strict tool use and JSON outputs alike. Requests in such an organization that set `strict: true` or `output_config.format` should have those settings removed, and the application's own code should validate the output.